**`workspace_id` of the default workspace**

`workspace_id` in Claude's beta Usage and Cost Analytics API holds the real ID of the default workspace, whereas the legacy Usage and Cost API represented that workspace as `null`. One case is an exception. For a Claude Enterprise integration that authenticates with an Analytics API key, the API returns `null` for `workspace_id` and also for `api_key_id`, so the change in how the default workspace appears is irrelevant there.